**I have $7.50 in / $37.50 out memorized as "the Opus batch price." Still accurate?**

That figure now applies only to two retired models. Claude Opus 4.1 (retired except on Claude Models on Google Cloud (Google managed) and Bedrock) and Claude Opus 4 (retired except on Claude Models on Google Cloud (Google managed)) are listed at $7.50 / $37.50 per MTok, where MTok means million tokens.

Newer Opus models cost much less through the Batch API:

| Models | Batch input | Batch output |
| --- | --- | --- |
| Claude Opus 5.6 and 5.5 | $2 / MTok | $10 / MTok |
| Claude Opus 5, 4.8, 4.7, 4.6 and 4.5 | $2.50 / MTok | $12.50 / MTok |

All of these rates already include the Batch API's 50 percent discount.